Gareth is writing onboarding notes for a team that uses Macs, Linux desktops and Windows laptops. He wants every newcomer to have a one-line shell shortcut that brings up Claude in the editor, but the line that works on his Mac is specific to that system.

The Claude Code VS Code extension uses one URL, `vscode://anthropic.claude-code/open`, to open a Claude Code tab in the focused VS Code window. Only the command that opens the URL differs by shell.

macOS:

```bash
open "vscode://anthropic.claude-code/open"
```

Linux:

```bash
xdg-open "vscode://anthropic.claude-code/open"
```

Windows PowerShell:

```powershell
Start-Process "vscode://anthropic.claude-code/open"
```

Windows CMD:

```cmd
start "" "vscode://anthropic.claude-code/open"
```

Gareth copies all four into his notes and keeps the empty `""` after `start` in the CMD version. With any of them, VS Code starts first if it isn't running.